**Q: I heard the Claude Code VS Code extension only works if you have a personal Claude subscription. Our company gets Claude another way, so are we out of luck?**

You heard wrong, since a claude.ai subscription is only one of four ways to use the Claude Code extension for VS Code. The others are a Claude Console account, where you pay for API usage; a third-party provider, meaning Amazon Bedrock, Google Cloud's Agent Platform, or Microsoft Foundry; and a Claude apps gateway that your organization runs. Be aware of one limit on third-party providers: features that need a claude.ai account, such as plan usage bars, voice dictation, and resuming cloud sessions, aren't available there.